# Fine print checklist for Claude's product analytics pages

Use this list before quoting figures from the product pages of Analytics on a Claude Team or Enterprise plan.

**Project numbers in Analytics > Claude Chat are for classic projects.** The page reports chats, projects and artifacts, each with a daily count, the percentage of users with 1 or more, and top users. Projects are also listed with their users, conversations and messages. Work in the new version of projects counts toward whichever product it bills to, so no per-project breakdown exists for it in the dashboard.

**Artifact creation and artifact reuse are in different places.** Analytics > Claude Chat shows artifacts created per day and the top 10 users by artifacts generated. For views and reuses of artifacts on Explore, owners open Organization settings > Artifacts and read Explore usage.

**Claude Design data has a prerequisite and a time zone.** Claude Design must be enabled for the organization. Analytics > Claude Design shows daily, weekly and monthly active users and a chart of daily and weekly trends, in UTC, with a daily refresh. Enterprise plans that have the Analytics API enabled can also get Claude Design analytics from that API.

**Claude Code value figures depend on adjustable inputs.** The Value tab of Analytics > Claude Code covers estimated productivity lift, time recovered (annual), cost per commit, per PR and per session, top spenders, spend concentration, automation leverage, observed metrics and calibrations. All of its formulas are displayed inline, and you can adjust the inputs to fit your organization's assumptions, so state those assumptions alongside the results.